An architecture firm's assistant carries a long project brief in a cached prompt prefix and launches structural simulations that run for a long time. After each lengthy pause, the developer finds that the next request to `claude-opus-5-6` no longer benefits from the cache.

The simulations use async tools on the Claude Messages API: the call gets a `status: "running"` result, the model calls the wait tool (`wait_20261101`), and the application holds that call, leaving it unanswered until output arrives. A wait that outlasts the prompt cache's lifetime loses the cache.

The application controls how long each hold lasts. It can declare a `max_wait_seconds` (an integer from `1` to `86400`) below the cache's lifetime and apply that limit itself, since the API doesn't enforce it. When the limit passes, it answers with `No news. The wait ended after {seconds} seconds.` The model can then call `wait` again, at the cost of more requests.